"AI teammates" is Asana's name for its AI agents. One of their key features is shared memory, which enables an agent to retain information from previous instructions so that multiple users can reuse that memory to complete tasks or jobs faster. Asana's Chief Product Officer, Arnab Bose, said, "AI teammates can be coached and trained as if they were a person on your team."